An explicit request for BPMN, or a user invoking the skill, is the stated condition for using one of the six skills in Claude's Lucid plugin. Working from descriptions or from models that already exist, it produces and modifies Lucid BPMN 2.0 diagrams of the process, collaboration, choreography and conversation kinds. The skill appears in the Claude marketplace under the name `lucid-diagram-bpmn`.